**I claimed the monthly API credits on my Claude Max plan. What happens to them if I migrate into an organization?**

New monthly credits stop in both cases, and the rest depends on the plan you move to. This applies to credits claimed on a Max or Ultra plan.

Moving to a Team organization ends the link between your plan and your Console organization. A Team Owner or Primary Owner can claim the team's credits once the Team plan has been active for seven days.

With a move to an Enterprise organization, the credits you already have stay usable until they expire. Enterprise plans aren't eligible for monthly API credits.